**Am I right that Zoom's WebSocket event for a webinar sign-up includes the link the person uses to join?**

You are. According to the WebSockets event reference in the Zoom plugin, a partner-built Claude plugin in Anthropic's knowledge-work-plugins repository, `webinar.registration_created` is triggered when someone registers for a webinar. Its payload object holds the webinar's `id` and `uuid`, plus a nested `registrant` object with `id`, `email`, `first_name`, `last_name` and `join_url`:

```json
"object": {
  "id": 9876543210,
  "uuid": "webinar-uuid-here",
  "registrant": {
    "id": "registrant123",
    "email": "attendee@example.com",
    "first_name": "Attendee",
    "last_name": "User",
    "join_url": "https://zoom.us/w/..."
  }
}
```

Note the two different `id` fields: the outer one identifies the webinar and the inner one identifies the registrant.